**I thought routing Claude Code through a gateway always meant picking a third-party product. Does Anthropic make one?**

It does. Claude apps gateway is Anthropic's own gateway, and it is self-hosted. It comes with SSO sign-in and OTLP telemetry.

Claude apps gateway isn't the only option for Claude Code. An LLM gateway that your organization already operates works too, provided it exposes a supported API format. Anthropic doesn't endorse, maintain, or audit those third-party gateway products, however. It also doesn't support routing Claude Code to non-Claude models through any gateway.